**Questions and answers about Adspirer Search Ads**

*Who makes the plugin, and what does it do?*
Adspirer makes it. Adspirer Search Ads lets a person run search campaigns on Google Ads and on Microsoft Advertising, also known as Bing Ads, from Claude.

*What does it run through?*
It uses the Search Ads MCP (Model Context Protocol) server, which Adspirer hosts.

*What does the "Verified" label on its listing mean?*
"Verified" is the plugin's developer tier in the Claude marketplace. Plugins in that tier come from developers whose identity Anthropic has verified, and here the developer is Adspirer.

*Under which marketplace categories is it filed?*
It is filed under Marketing, APIs and Websites.

*Which campaign settings can it manage?*
The listing names bids, budgets and responsive search ad copy. It says the plugin manages these across Search, Shopping and Performance Max campaigns.

*Where do questions about pricing or limits go?*
The plugin includes a skill called `adspirer-search-docs` for questions about Adspirer itself. Pricing, plans, quota and tool-call limits are among its subjects. It also explains what Adspirer can do and how to connect an ad account, and it answers questions on supported platforms and AI clients, security, and troubleshooting.